**Q: Finance balked at our number for iterating on a Claude app's eval. What can I offer to shrink it?**

A: There are four levers for lowering the total cost of an eval hill-climb loop:

- Run fewer rounds.
- Run fewer reps of each case.
- Use a cheaper judge model, if the eval is model-graded.
- Trim the eval to its discriminating cases: rank cases by cross-rep variance in the baseline run and keep the top K.

The trim comes with a condition, which is a final run of the full set on both the baseline and the winner to confirm the result. Whichever lever gets chosen, the default is still the same set of cases every round, and the rounds, reps and case count you present must match what you run.